**Q: If I call the beta files service in PHP, I get the old beta response format, right? That's the point of the beta namespace?**

That stopped being true in version 0.45.0 of the Anthropic PHP SDK (2026-08-31). Since then, `$client->beta->files` and `$client->beta->skills` no longer send the `files-api-2025-04-14` and `skills-2025-10-02` headers. They return the same shapes as the generally available `$client->files` and `$client->skills`, delivered as `Anthropic\Beta\…` classes.

The old shapes still exist in one case: raw HTTP requests that keep sending those dated headers continue to receive the beta shapes. A system that mixes SDK calls with such raw requests will see both formats.